Sofia, a product manager, had Claude run code to analyze survey data and now wants her director to see the whole conversation. She can't share it, so she has started taking screenshots. When she reports the problem, the helpdesk technician sees that Share chats is on and is briefly stumped.

The answer is a second setting. Her company runs unified Claude on Claude Enterprise, in which chat and Cowork are one experience and Claude works on files and code in the cloud. A conversation that used its sandbox can be shared only when two settings in Organization settings are both on: Share chats and Share cloud sessions. One without the other isn't enough.

The technician therefore checks Share cloud sessions as well. Sharing is among the areas that admins review in the check-settings stage of a unified Claude rollout.